A streaming client that waits for a `data: [DONE]` event, or that parses data-only server-sent events (SSE), is written for an older Claude API format. So is code that looks for the legacy `exception` or `truncated` values in responses. The done event and both values were removed, and every SSE event became a named event, in API version `2023-06-01`.